# The WorkOS Plugin in the Claude Marketplace

WorkOS is one of the plugins listed in the Claude marketplace. Its listing describes the contents as "WorkOS integration skills" and names seven areas that they cover:

- AuthKit
- SSO (single sign-on)
- Directory Sync
- RBAC (role-based access control)
- Vault
- Audit Logs
- Migrations

API references are part of the same list, so the plugin covers reference material as well as these product areas. An "Add to Claude" link appears on the listing page.

## Starting without an account

The first claim in the listing concerns AuthKit. It says that WorkOS AuthKit can be set up by someone who has no WorkOS account, using one command:

```
npx workos@latest install
```

By the listing's account, this command provisions an environment, and the user can claim that environment later. Creating a WorkOS account is therefore not a step that has to come before the AuthKit setup.

## How the plugin is divided

Under the heading "What's included", the listing shows two skills, each with a description of when it should be used. One carries the same name as the company in lowercase, `workos`. The other is `workos-widgets`, whose name refers to WorkOS Widgets. These two skills make up the plugin's listed contents.